**The `resumeDropsTurn` option**

`resumeDropsTurn` is an option in the Claude Agent SDK for TypeScript that works together with `resumeSessionAt`. Version 0.3.223 added it. It declares which turn a truncating resume intends to drop. The CLI checks the resume against that declaration and refuses it if anything other than the declared turn would be discarded.